The failed-upload table of the Claude Platform Plugins API maps each upload response to whether the files were stored and what to do next. It also covers a resent Create a plugin request whose response is neither a success nor `409 plugin_name_taken`. Such a response gets the usual handling: fix the cause for `400`, `401`, `403`, or `413`, wait for `retry-after` and send again for `429`, and run the registration again for `503` with `registration_pending`.